**Q: Our collector ingests traces at `/ingest/spans`, not the usual `/v1/traces`. Can the Claude API's OpenTelemetry export handle a nonstandard path?**

Yes. Set `traces.endpoint_url` on the telemetry destination to the full URL of your traces endpoint. The Claude API posts traces to it exactly as given and appends nothing. A body for the beta endpoint `POST /v1/organizations/telemetry_destinations`:

```json
{
  "endpoint_url": "https://gateway.example.com",
  "workspaces": {"type": "all"},
  "traces": {"endpoint_url": "https://gateway.example.com/ingest/spans"}
}
```

Any path is allowed here, but the other rules of the top-level `endpoint_url` still apply: `https`, a hostname instead of an IP address, port 443 if a port is given, no query string, fragment or username and password, and at most 2,048 characters. It must also have the same scheme, host and port as `endpoint_url`, so it can't point traces at a different server.